For an MCP server to deliver a widget's HTML, it registers the page as a resource under a URI such as `ui://widgets/picker.html`. The resource handler returns a `contents` array whose entry carries the `uri`, a `mimeType` and the HTML string as `text`:

```typescript
registerAppResource(server, "Picker", "ui://widgets/picker.html", {},
  async () => ({
    contents: [{ uri: "ui://widgets/picker.html", mimeType: RESOURCE_MIME_TYPE, text: pickerHtml }],
  }),
);
```

Here `pickerHtml` is the finished picker page. In this example from the `mcp-server-dev` plugin's `build-mcp-app` skill, the MIME type constant `RESOURCE_MIME_TYPE` and the function `registerAppResource` both come from `@modelcontextprotocol/ext-apps/server`.